The stakeholder-update skill in Anthropic's Product Management plugin sorts updates into four types and has Claude ask the user which one is wanted. Weekly is a regular-cadence update on progress, blockers and next steps. Monthly is a higher-level summary with trends, milestones and strategic alignment. Launch announces a feature or product launch with details and impact. Ad-hoc is a one-off update for a specific situation such as an escalation, a pivot or a major decision.